**Q: What does `sandbox_runner.py` do?**

In the claude-quickstarts Modal demo, `sandbox_runner.py` runs inside each Modal Sandbox and makes one call:

```python
client.beta.environments.work.worker(...).handle_item()
```

That call builds the per-session tool context and downloads the agent's skills into `/workspace/skills/<name>/`. In the demo's default setup the download fails, because the skills API accepts only the environment key and the Sandbox does not hold it. Next it runs a `SessionToolRunner`, which covers the heartbeat, reconcile, the event stream, dispatch of the `bash`, `read`, `write`, `edit`, `glob` and `grep` tools, and posting results. On exit it force-stops the work item. The Daytona demo in the same repository uses an identical copy of this file.